An engineer reviewing a finance toolkit for Claude wants to know what runnable code ships with it, apart from the written instructions.

The `creating-financial-models` skill, a custom skill in Anthropic's claude-cookbooks repository, includes two scripts. Its `SKILL.md` file lists them this way:

```
- `dcf_model.py`: Complete DCF valuation engine
- `sensitivity_analysis.py`: Sensitivity testing framework
```

The first, `dcf_model.py`, is a complete engine for discounted cash flow (DCF) valuation. The second, `sensitivity_analysis.py`, is a framework for sensitivity testing, the capability that tests how key assumptions affect a valuation. Code of this kind is a normal part of a skill, since Skills are packages of instructions, executable code and resources that Claude can discover and load dynamically.

The skill describes four core capabilities, including Monte Carlo simulation and scenario planning, but its list of included scripts has only these two entries.